Partway through a tenant's question about a leaking dishwasher, a home repair advice app hands the chat from Claude Haiku 4.5 to Claude Haiku 5.5. The developer's hand-off code strips the history down to the last user message, on the guess that one model can't use another's earlier work.

For this direction the guess is wrong. A switch from Claude Haiku 4.5 to Claude Haiku 5.5 keeps the conversation's reasoning, which travels in thinking blocks within the assistant turns. A router or fallback that moves a conversation between models should keep sending the whole history.

The developer removes the stripping step, sends the complete `messages` array, and sets `model` to `claude-haiku-5-5`. Because Claude Haiku 5.5 returns a 400 error for `thinking: {"type": "enabled", "budget_tokens": N}`, the hand-off sends `{"type": "adaptive"}` or omits `thinking`.